**Locking down privileges, files, network and resources in one command**

An operator may want a Claude Code or Agent SDK agent to run as non-root, with no external network apart from a proxy socket, an immutable root filesystem, two temporary writable directories, read-only code, and limits on memory, CPUs and process count. One possible Docker configuration covers all of these goals in a single `docker run` invocation:

```bash
docker run \
  --cap-drop ALL \
  --security-opt no-new-privileges \
  --security-opt seccomp=/path/to/seccomp-profile.json \
  --read-only \
  --tmpfs /tmp:rw,noexec,nosuid,size=100m \
  --tmpfs /home/agent:rw,noexec,nosuid,size=500m \
  --network none \
  --memory 2g \
  --cpus 2 \
  --pids-limit 600 \
  --init \
  --user 1000:1000 \
  -v /path/to/code:/workspace:ro \
  -v /var/run/proxy.sock:/var/run/proxy.sock:ro \
  agent-image
```